**We've built a few extraction workflows already, and my understanding is that clinical-note-extract automatically saves its results to one fixed folder. Correct?**

That's mistaken on both counts. The clinical-note-extract skill in Anthropic's anthropics/healthcare repository tells Claude to offer to write the files, and the location is not fixed. The offer covers two things: `records.json`, which is the structured output, and the review itself. Claude proposes writing them to this directory:

```
~/.claude/data/healthcare/clinical-note-extract/<run-id>/
```

The alternative is a path of the user's choosing. The offer comes below the review table, together with the completeness line and the list of flags, as part of Step 4, the skill's review output step.